**Haloo Trademark Clearance: How the Search Works**

Haloo Trademark Clearance is a listing in the Claude marketplace that connects Claude to Haloo, so that trademark clearance workflows can take place directly in Claude. Trademark clearance means searching existing trademark records for conflicts with a proposed mark, such as a new brand name. The listing's summary reads: "Full trademark clearance search, direct in Claude."

The word "full" marks a distinction that the listing draws itself. By its account, what Haloo performs is "a deep, full clearance search, not a knockout." Two foundations are credited for the system: it is described as built on examiner methodology and as trained on real-world trademark outcomes.

Coverage is the next claim. Haloo is said to scan hundreds of millions of records held in live global trademark registries, and to apply 62 retrieval algorithms as it does so. Those algorithms look for five kinds of conflict:

1. identical
2. phonetic
3. visual
4. conceptual
5. related

An exact match is therefore one category among five, alongside conflicts of sound, appearance and concept and the category called related.

Once candidates are retrieved, they are put in order. The listing states that Haloo ranks results by likelihood of confusion and that each result comes with a legal rationale. A reader of the results sees both where a record stands in the ranking and the legal reasoning attached to it.

These descriptions of method, scale and ranking are claims made in Haloo's marketplace listing.